**Before submitting to Message Batches, I run each conversation through Claude API token counting. Some counts fail with "bound to a different conversation." Those items are doomed in the batch too, correct?**

Not necessarily, because the two features treat a failed prefix check differently. The prefix check fails when something before a thinking block changed after Claude produced it. Token counting on the Claude API can answer that with the 400 error "The block is bound to a different conversation."

A Message Batches item that leaves `prefix_mismatch_behavior` unset never gets that 400. The API drops its invalid thinking blocks or, on some models, can let them through. An item does fail if you set `"error"` in its `params.thinking.block_binding`; it then resolves as `errored`. Either way, the failed count shows that your history changed before a thinking block.